# Pruning an overgrown environment file, line by line

An operator of a self-hosted Claude Managed Agents deployment (beta) found one shell file sourced on every machine. The worker host runs `ant beta:worker poll` (the poller) with an `--on-work` script, which the poller calls for each claimed work item. A second machine handles webhooks.

```bash
export ANTHROPIC_ENVIRONMENT_ID=...
export ANTHROPIC_ENVIRONMENT_KEY=...
export ANTHROPIC_SESSION_ID=...
export ANTHROPIC_WORK_ID=...
export ANTHROPIC_BASE_URL=...
export ANTHROPIC_WEBHOOK_SIGNING_KEY=...
```

**Lines 1 and 2 stay on the worker host.** The ID names the environment whose queue the worker serves, and the key authenticates the worker to that queue. You set them, or pass `--environment-id` and `--environment-key` to the CLI, and the poller hands both values to the script.

**Lines 3 and 4 are deleted.** The poller sets these for the script. `ANTHROPIC_SESSION_ID` identifies the session that a claimed work item represents, and `ANTHROPIC_WORK_ID` identifies the claimed work item, so neither is host configuration.

**Line 5 is optional.** `ANTHROPIC_BASE_URL` overrides the default API endpoint from the worker host. This team uses the default, so the line goes.

**Line 6 moves.** `ANTHROPIC_WEBHOOK_SIGNING_KEY` verifies incoming webhook payloads, and you set it on the webhook handler host.

**One variable is absent and needs attention elsewhere.** `ANTHROPIC_WORK_SECRET` is the work item's secret for its session. The script receives session details as environment variables and the work item as JSON on standard input, but the poller does not set this variable. Forwarding the secret is your responsibility.

After the cleanup, the worker host's file holds two lines:

```bash
export ANTHROPIC_ENVIRONMENT_ID=...
export ANTHROPIC_ENVIRONMENT_KEY=...
```